The enrollment approval flow in Claude centralized management (beta on Enterprise plans) has every child organization sign off on the proposed parent organization admins. Changing the proposed admins asks every child organization to approve again. If an organization still hasn't approved after seven days, an eligible admin of another organization may be able to approve on its behalf. Eligible admins are Primary Owners of Claude Enterprise or Team organizations and Admins of Console organizations.